**Q: We're on Claude Platform on AWS and our KMS key policy uses the compartment condition. My understanding is that the workspace's `compartment_id` has to be in the policy before we attach the key. Correct?**

A: Correct. According to the `anthropic_beta_workspace` docs for the Anthropic Terraform provider, Claude Platform on AWS has no separate validation value for a customer-managed encryption key (CMEK). Your organization's own key is validated against the Workspace's own `compartment_id`, the identifier of its encryption compartment, when the key is attached. If the key policy uses the compartment condition, add that value to it before attaching the key.

Organizations that are not on Claude Platform on AWS differ here. For them, the key configuration that the CMEK integration guide requires includes a separate value used during key validation.